When every failure mode of a project is existential, the problem selection workflow in Anthropic's Bio-Research plugin treats the project as too risky and sends the researcher back to risk assessment, Skill 2. A plan lacking clear decision points is read as needing more flexibility, which means revisiting parameter strategy in Skill 4. The Meta-Framework of the scientific-problem-selection skill lists these as the red flags from Skills 5-6, its decision tree and adversity planning steps.